A session in the Code tab of Claude Desktop can reach beyond its own chat in three ways. External tools such as GitHub, Slack, and Linear can be connected to it. Claude can be allowed to open apps and control your screen. Claude can also be allowed to act on your other sessions by checking on them, sending them messages, or archiving them.